A debate coaching tool is meant to highlight which evidence card supports each sentence of a practice rebuttal. Its developer has spent an afternoon logging replies from Managed Agents, hunting for the references, and suspects a parsing bug.

The parser is fine. The cards arrive in tool results as `search_result` blocks, the Claude Platform content type that gives text a `source` and a `title`, and each has `citations.enabled` set to `true` as Managed Agents requires. Even so, `agent.message` events don't include citations, so code that reads those events has nothing to extract.

Sentence highlighting fits the Messages API. It accepts the same blocks in a tool result or directly in a user message, and with citations enabled, they appear on the text blocks that draw on the cards. A prompt that asks for only JSON might yield few or no citations.